`claude plugin marketplace update` and `/plugin marketplace update` both refresh a Claude Code marketplace, the catalog that plugins are installed from, but they confirm success in different words. The first runs in a terminal and prints `Updated marketplace: <name>`. The second is typed inside a Claude Code session and shows `✔ Updated 1 marketplace`.

```text
/plugin marketplace update <marketplace>
```